**Why a manually entered model ID can be replaced in Claude for M365**

The Claude for M365 add-in swaps out a typed model ID when an `anthropic`-format gateway (`gateway_api_format: anthropic`) lists Claude models and that ID isn't among them. Manual entry is therefore usually a dead end if `GET /v1/models` already returns Claude models and sign-in still stalls. What resolves it is action from IT: either a corrected model list or permission for the user's token to call the listed models. Users meet this situation on the "Enter model name" screen.